`ImageContent`, defined in the 2026-07-28 schema of the Model Context Protocol (MCP), stands for an image provided to or from an LLM. Its `type` is always `"image"`. The `data` string contains the base64-encoded image, and `mimeType` names the image's MIME type; all three must be present. Two further fields are optional: `annotations`, which inform the client how the object is used or displayed, and `_meta`.

```ts
interface ImageContent {
  type: "image";
  data: string;
  mimeType: string;
  annotations?: Annotations;
  _meta?: MetaObject;
}
```